**Q: How does Claude Tag's self-hosted Agent Proxy handle GitHub? Does it go straight out from our network?**

Not when the session uses Anthropic-managed git, meaning that Anthropic makes the session's GitHub requests. In that case the proxy (public beta, for self-hosted environments) decrypts the session's requests to github.com, which serves git, and to GitHub's API, upload, and archive hosts. It sends each one to Anthropic whole, and Anthropic makes the request as the session's GitHub identity.

The relay can include requests to a GitHub Enterprise host your organization has registered with Claude, even in a session whose repositories are all on github.com. Requests from tools other than git are relayed too, when those tools trust the proxy's interception certificate authority (CA).